A freelance systems technician keeps an inventory of every add-on that a client's staff use, with a line for each part it contains and any outside address it contacts. A translator at the client wants a tool that turns her plain-text drafts into Word files, so he needs to fill in a new entry.

The tool is Markdown to Word, a Claude marketplace plugin from Pagespool, and its listing shows two items under "What's included." The first is Pagespool for Pandoc, which connects to `api.pagespool.com`. The second is named `markdown-to-word`, and its description says to use it when someone wants text as an editable Word document (.docx) or as an EPUB book. His inventory entry therefore has two rows, with `api.pagespool.com` recorded against Pagespool for Pandoc.